**Pass criteria for an MCP tunnel server certificate**

The server certificate check for a Claude Enterprise MCP tunnel that uses your own certificates has three results, and a pass needs all of them. Trust means `openssl verify` prints `tls.crt: OK`. Hostnames means each route's hostname or the tunnel domain wildcard appears as a `DNS:` entry. Key means the certificate and key comparison prints `key matches` with no passphrase prompt. When any result is missing, compare the CA (certificate authority) certificate and the server certificate with the certificate requirements, then issue a server certificate that passes.